An engineering manager at a property-rental site, who answers for the team's budget, asked what the next eval run would cost in dollars.

With the single-agent-loop skill from Anthropic's single-agent-loop-kit, Claude gives the size of a paid run beforehand as tasks times reps, along with a token estimate from `scripts/estimate.py`, which works from a run that was already measured. It says what the estimate rests on and how far to trust it. After the run, it shows the estimate next to what was used.

Claude does not turn tokens into money unless the person provides their prices, so the manager would need to supply them. Claude also says that the estimate leaves out its own usage while reading and editing, which the skill cannot measure.